Boston Consulting Group (BCG) stated in Anthropic's 2026 State of AI Agents report: "If 2025 was the 'year of agents', 2026 will be the year we start to put them to work." BCG reported that its clients succeed and realize profit-and-loss (P&L) impact faster when they transform their systems end-to-end with agents at the center, rather than as a tack-on to legacy processes. It also said AI transformation must serve a business strategy, with the business challenges to solve as a North Star.